**We're furious about this knockoff, so I figured Claude's ip-legal plugin would make the letter hit harder by piling on strong descriptive language. Right?**

No, the plugin's cease-desist skill points the other way. One of its drafting rules, in Anthropic's claude-for-legal repository, is "Specificity over adjectives." It tells Claude to fill a cease-and-desist letter with dates, URLs, registration numbers and samples instead.

The skill gives its reasoning in one line: "Adjectives are a draftsperson's tell that the facts are thin." In other words, the rule treats heavy adjective use as a signal that the sender lacks concrete facts. The useful input for the draft is therefore the dates, URLs, registration numbers and samples themselves.